HIPAA ineligibility in Claude Managed Agents is product-wide: it applies to all Managed Agents sub-features. Self-hosted sandboxes, the beta feature that runs an agent's tool calls on infrastructure you control, are one of those sub-features, so they share the "Not eligible" status and cannot be used under HIPAA. The applicable endpoints are `/v1/agents`, `/v1/sessions`, and `/v1/environments`.